**How many tools does the Orla connector give Claude, and which names go with bookkeeping and with listing things?**

The Orla connector for Claude lists 18 tools, all prefixed with `orla_`. Four of them have names that line up with the connector's four writes, which are recording a transaction, correcting one, setting a budget's limit and recording a shared expense:

```
orla_book_transaction
orla_amend_transaction
orla_set_budget
orla_add_shared_expense
```

Six more are listing tools:

```
orla_list_accounts
orla_list_budgets
orla_list_categories
orla_list_payments
orla_list_shared_expenses
orla_list_transactions
```

The remaining eight are `orla_net_worth`, `orla_split_balances`, `orla_whoami` and five risk tools.